A graduate student named Oren is writing a typed wrapper around the Claude beta Messages API. His research assistant needs web access and a way to look through a large tool catalog, and he wants the exact type names that a tool definition may take.

Those names are members of `BetaToolUnion`, the union of tool types in the beta API. Among them are:

- Web tools: `BetaWebSearchTool20260318` and `BetaWebFetchTool20260318`.
- The advisor tool: `BetaAdvisorTool20260301`.
- Two tool search tools: `BetaToolSearchToolBM25_20251119` and `BetaToolSearchToolRegex20251119`.

Oren should copy the names carefully, because only the BM25 name has an underscore before its digits. The union also lists other web tool versions, such as `BetaWebSearchTool20260209` and `BetaWebFetchTool20260309`, so his wrapper treats each version as a separate type.